A Spanish speaker in Madrid and one in Mexico City can each pick a regional version of the interface, because the Claude web and desktop apps offer Spanish (Spain) and Spanish (Latin America) as separate entries. Portuguese speakers find one entry in the same "Language" list, and it is labeled Portuguese (Brazilian).